A systems administrator at a logistics company is sketching, for a new teammate, which services are involved in their Claude Desktop rollout. He leaves Anthropic's support vendor off the drawing because nobody at the company has ever opened a support conversation.

The vendor belongs on the drawing. The company manages Claude Desktop with the Enterprise Admin Console, where administrators save the configuration that Anthropic delivers to users' apps. In such a deployment, Anthropic sends its support vendor a record about the organization whether or not anyone contacts support, and Anthropic stores these details too. The record has details such as the organization's ID, name, plan, creation time, and a count of members and pending invitations. It is sent when the organization is created, and again at some later events, such as when a person accepts an invitation.